A Claude API reply in C# is a collection of content blocks, so writing the answer to the console means selecting the text blocks first. After `client.Messages.Create` returns a `message`, loop over `message.Content`, obtain a `textBlock` where one is available, and print `textBlock.Text`. The Anthropic C# SDK combines the check and the extraction in one call, `block.TryPickText(out var textBlock)`:

```csharp
foreach (var block in message.Content)
{
    if (block.TryPickText(out var textBlock))
        Console.WriteLine(textBlock.Text);
}
```